**Rewriting an agent message comparison for Java SDK v3**

Code that told beta Managed Agents union variants apart with `is*()`, `as*()` or a visitor survives the upgrade to Claude Java SDK v3 untouched. Code that compared a required single-value field with an enum member does not, since that enum and `type()` are gone. Wrap the string in a `com.anthropic.core.JsonValue` and compare it with what `_type()` returns:

```java
// Before
if (message.type().equals(BetaManagedAgentsAgentMessageEvent.Type.AGENT_MESSAGE)) {}

// After
if (message._type().equals(JsonValue.from("agent.message"))) {}
```